**`CLAUDE_CODE_DISABLE_EXPLORE_PLAN_AGENTS`**

`CLAUDE_CODE_DISABLE_EXPLORE_PLAN_AGENTS` disables Claude Code's built-in Explore and Plan subagents when set to `1`. Claude then explores with its search tools or with the general-purpose subagent. This environment variable requires Claude Code v2.1.198 or later. For removing every built-in subagent type in the Agent SDK or in non-interactive mode, the variable to use instead is `CLAUDE_AGENT_SDK_DISABLE_BUILTIN_AGENTS`.

```bash
export CLAUDE_CODE_DISABLE_EXPLORE_PLAN_AGENTS="1"
claude
```